**claude.ai connectors that stay off after an admin allows them**

Some claude.ai connectors can remain unavailable in Claude Code even though an administrator allowed them next to a deployed `managed-mcp.json`. In a cloud session whose host, such as a self-hosted runner, has a `managed-mcp.json`, the connectors delivered to that session are still suppressed. Connectors that do get loaded remain subject to the `allowedMcpServers` and `deniedMcpServers` lists. Both exceptions hold while the managed setting `allowAllClaudeAiMcps` is `true`.